An agent that renames variables across a dance studio's class-scheduling codebase has no use for the web. Its developer wants all the built-in tools available except searching and page fetching, and has started writing out a setting for every tool one at a time.

The `agent_toolset_20260401` entry in Claude Managed Agents splits this into two levels. `default_config` sets behavior for the whole toolset, and `configs` holds entries for individual tools, identified by `name`. This entry goes in the `tools` list of `client.beta.agents.create` in the Python SDK:

```python
{
    "type": "agent_toolset_20260401",
    "default_config": {"enabled": True, "permission_policy": {"type": "auto"}},
    "configs": [
        {"name": "web_fetch", "enabled": False},
        {"name": "web_search", "enabled": False},
    ],
}
```

Only the two exceptions need spelling out. `web_fetch` and `web_search` run on Anthropic's servers, and `unrestricted` networking and self-hosted environments do not limit them. Anthropic advises turning them off unless the job needs the web.